**When an owner asks for eight unrelated metrics**

Eight unrelated metrics in a single request probably amount to two reports. Bundling them all together would give the business owner one unreadable pack, so Claude is directed to propose splitting the request instead. The direction comes from the report-builder skill, part of the Small Business plugin from Anthropic, which states it among its spec rules as "One report, one purpose."